**Q: I'm nervous about switching on the Google Drive connector for our organization. Once it's enabled, can Claude read everyone's files?**

No. A connector gives Claude access to a tool your teams use, and enabling one clears only the first of three gates. An admin enables the connector org-wide, the user's role has to include it, and each user then links their own account. The exception to that last step is when your organization sets up managed authorization through its identity provider. Even with all three gates passed, Claude reaches only the data that falls within that particular user's existing permissions. If an analyst can't open a folder in Google Drive, Claude working for that analyst can't open it either.